Sign in with Claude, the Claude Platform feature that lets people log in to an application with their Claude account, is a Beta Service. This means that it is prerelease software. It is provided under the developer's agreement with Anthropic, such as the Commercial Terms of Service, together with the Service Specific Terms. During the beta, its endpoints, parameters and behavior can change, and it might not be suitable for production use.